Anthropic-built Claude plugins, which bundle skills, subagents and connectors for a practice area, are open source. Anthropic's guide for the legal industry explains that firms can therefore install them as shipped, or fork them to swap in their own playbooks and add approval workflows. Partner plugins play a different role: they bring specialized data and provider-built skills into Claude.